**Service account has an explicit membership row for the default workspace. What's left after I delete it?**

The implicit `workspace_user` membership is left. When the Claude API's Remove Workspace From Service Account endpoint (`DELETE /v1/organizations/service_accounts/{service_account_id}/workspaces/{workspace_id}`) deletes an explicit default-workspace row, the service account reverts to that implicit membership instead of leaving the default workspace altogether. Sending the DELETE again won't finish the job. At that point the request targets the implicit default-workspace membership, and a DELETE against it returns 200 but is a no-op, so the service account remains a member.